**Q: Can a headless Claude Code run stop at a tool call and pick up again later, with my hook getting another look at it?**

It can, as of Claude Code 2.1.89. That release added a `"defer"` permission decision to `PreToolUse` hooks. With `"defer"`, a headless session can pause at a tool call. You then resume the session using the `-p --resume` flags:

```bash
claude -p --resume
```

On resume, the `PreToolUse` hook re-evaluates the call. The decision is postponed rather than settled at the pause, and the hook makes its evaluation again when the session continues.